# Questions from Windows users of Claude Desktop about folders and windows

**How does a task get access to a folder on a mapped network drive?**
Ask Claude to use the folder. Claude Desktop v19.39161.4 (2026-12-18) changed tasks on your computer on Windows so that Claude then asks you to allow that folder. The question comes once per task, so a new task asks again. In earlier versions, you had to choose the folder in a picker yourself.

**Can a WSL Code session move to another folder?**
Yes, if the session has no worktree. Version 19.39161.1 (2026-12-17) added this move for WSL sessions and for SSH sessions, through Change folder… or the `/cd` command.

**What about adding a folder to a session?**
The same release gave WSL sessions Add folder and the `/add-dir` command. It listed those two for WSL sessions, while the folder move went to both SSH and WSL sessions.

**An MCP server asks a question during an SSH or WSL session. Can it be answered there?**
Yes. Answering questions that MCP servers ask you was added to both kinds of session in v19.39161.1.

**Is there a way to undo closing a session window?**
A session window is a window for Code sessions that you open with File > New Window. Version 19.39161.4 added a shortcut that reopens the one you just closed, together with its sessions and layout. Press Ctrl+Shift+T in the Code tab on Windows. Linux uses the same keys, and the other form of the shortcut is Cmd+Shift+T. Third-party deployments did not receive this shortcut in v19.39161.4.